**Cloud or local: which deployment does Anthropic's modernization guidance favor for AI coding tools?**

Anthropic's Code Modernization Playbook doesn't pick one. It points to having both cloud-based and local deployment options available. Its argument is that offering both ensures all organizations can benefit from AI coding assistance, whatever their security posture or infrastructure constraints happen to be. The point appears in the playbook's discussion of flexible deployment, which it counts among the capabilities to assess when choosing an agentic coding solution for legacy modernization. Alongside it, the playbook says such tools must operate in terminals, integrate with IDEs, or run as headless command-line tools for automation.